**What to settle first when leaving Claude Enterprise**

Existing cloud agreements, identity setup, public sector needs, data residency options, native web search, and who processes conversation data all bear on one question: whether inference runs on Microsoft Foundry, Amazon Bedrock, Google Cloud's Agent Platform, or your own LLM gateway. Three other questions rank alongside it. Admins must pick how users authenticate to the provider, how devices receive configuration, and whether import stays open or is limited by putting the organization's ID in `allowedOrganizationUuids`. Together these are the four decisions with the greatest effect on a pilot of Claude Desktop on a third-party provider (3P).